Devon deploys the same Zoom meeting bot three ways: for important live meetings, for low-budget bulk processing, and on his laptop for testing. He wants different retry behavior without editing code. The Meeting SDK Bot (Linux) guide in the partner-built Zoom plugin (anthropics/knowledge-work-plugins) shows three example profiles set through environment variables for join attempts, join interval, reconnect attempts and reconnect base delay.

```bash
# High-priority production bot (aggressive retries)
export BOT_JOIN_RETRY_ATTEMPTS=10
export BOT_JOIN_RETRY_INTERVAL_MS=30000  # 30s
export BOT_RECONNECT_MAX_ATTEMPTS=5
export BOT_RECONNECT_BASE_DELAY_MS=1000  # 1s

# Cost-sensitive batch processing (conservative)
export BOT_JOIN_RETRY_ATTEMPTS=3
export BOT_JOIN_RETRY_INTERVAL_MS=120000  # 2min
export BOT_RECONNECT_MAX_ATTEMPTS=2
export BOT_RECONNECT_BASE_DELAY_MS=5000   # 5s

# Development/testing (fail fast)
export BOT_JOIN_RETRY_ATTEMPTS=2
export BOT_JOIN_RETRY_INTERVAL_MS=10000   # 10s
export BOT_RECONNECT_MAX_ATTEMPTS=1
export BOT_RECONNECT_BASE_DELAY_MS=1000   # 1s
```

Production tries often and quickly, batch processing tries less and waits longer, and the testing profile gives up soonest. Devon exports one block per environment.